For Claude Managed Agents (beta), the zero data retention status is "Not eligible". Zero data retention is usually shortened to ZDR. The status carries one exception, and the exception has two conditions that must both hold: the Managed Agents are self-hosted, and they fall under Legacy ZDR. Outside that combination, Managed Agents is not eligible for ZDR. Its sessions are stateful resources whose transcripts persist until you delete them.